**Disease/Intervention-Specific Criteria (clinical-trial-protocol skill)**

Disease/Intervention-Specific Criteria are the last group of inclusion criteria, items 11-15, in the clinical-trial-protocol skill from Anthropic's anthropics/healthcare repository. Claude adds 3-5 of them to fit the intervention and indication being studied. The skill offers four examples: measurable disease per RECIST (a set of tumor response criteria), a specific symptom severity, no active CNS (central nervous system) metastases, and being a candidate for a specific procedure.